Away from her desk, a researcher named Lucía follows a long analysis through the Claude app. Claude has just generated a chart, and she wants to see the file itself rather than a path on a distant machine.

Claude Code's `SendUserFile` tool delivers files from the session to the Claude app, with an optional caption. A generated report, a diagram or a screenshot are typical examples. The tool requires the desktop app, Remote Control or a cloud session, so Lucía can ask Claude to send the chart if her session is one of those. With Remote Control or in a cloud session, the files pass through Anthropic-hosted infrastructure. `SendUserFile` is off in most sessions on third-party providers.